Lowering `scheduler.claim_poll_interval` makes a self-hosted Claude Managed Agents server check the database for waiting work more often whenever it has a free turn slot. The default is `1s`, and the smallest allowed value is `50ms`. Its environment variable is `CMA_SCHEDULER__CLAIM_POLL_INTERVAL`. The setting is for `store.backend: postgres` only, so it doesn't apply to a server that uses the `memory` store.